**Checking whether Claude prompt caching is working**

To judge a caching strategy, a developer watches how many tokens each Claude API response reports as newly written and how many as retrieved from cache. Adding both numbers to the uncached remainder yields the request's total input tokens. With the Python SDK, this line prints the usage of a Messages API `response`:

```python
print(response.usage.model_dump_json())
```

Writes appear in `cache_creation_input_tokens`, reads appear in `cache_read_input_tokens`, and the remainder appears in `input_tokens`.